Overnight, a batch job asks Claude Fable 5.1 to write small helper scripts for a 3D-printing shop's order queue. In the morning a few tasks have no script attached, and the job marked them successful because it only checks whether the request threw an error.

The field to inspect is `stop_reason`. Claude Fable 5.1 runs safety classifiers, and a response can come back with:

```text
stop_reason: "refusal"
```

This can happen on benign coding requests too, in which case it is a safeguard false positive rather than a sign that the shop asked for something harmful. The job should read `stop_reason` on each response and treat `"refusal"` as its own outcome instead of counting it as finished work. Anthropic's guidance covers both handling refusals with a fallback and reducing safeguard false positives on Claude Fable 5.1.